**Getting "blocked by the network egress proxy" from Claude Tag. I added the domain and even set up a connector. Still blocked. What am I missing?**

Neither change can clear that particular message. When the session runs in an Anthropic-hosted environment, "blocked by the network egress proxy" comes from Claude's built-in fetch tool, and a domain entry or a connector has no effect on it. Domain entries are the fix for hosts that a command such as `curl` calls through Agent Proxy. For the fetch tool, give the Slack channel an environment that allows the host. Then retry the request in a new thread; the fetch that failed should succeed there if the fix worked.